**curl's `-H @-` form for the admin token**

`-H @-` makes curl take a header from stdin. When calling the Claude Code self-hosted environment endpoints (public beta on Team and Enterprise plans), use it to pass `$ADMIN_TOKEN`, an Owner's claude.ai OAuth access token, so the token never lands in curl's argument list, the process list or the build log. It requires curl 7.55 or later. Older curl treats `@-` as a literal header and sends the request without authorization.

```bash
curl -fsS -X DELETE -H @- \
  -H "anthropic-beta: ccr-byoc-2025-07-29" -H "anthropic-version: 2023-06-01" \
  "https://api.anthropic.com/v1/code/runners/self-hosted/pools/$ENVIRONMENT_ID" \
  <<<"Authorization: Bearer $ADMIN_TOKEN"
```